A laundry pickup service's developer has an idea: look up past tickets that resemble each new one, and hand those to Claude as examples. A teammate doubts that the extra work will pay off and wants both a worked guide and a measured result.

Anthropic's classification recipe offers both, at https://platform.claude.com/cookbook/capabilities-classification-guide. It lays out in detail how to run a similarity search over a dataset of examples held in a vector database and retrieve the most relevant ones for a given query. The approach has been shown to improve accuracy from 71 percent to 93 percent.

It fits cases where support requests are too varied for one prompt to hold enough examples, as with the service's mix of stains, missing socks and missed pickups. The developer can measure the effect on the service's own Claude API classifier by comparing predicted intents with actual intents in test cases.